**How do I tell where a Slack workspace's model and reply mode come from in Terraform?**

*I'm listing Claude Tag workspaces with the Anthropic Terraform provider and can see `model` and `reply_mode` values, but I can't tell which level set them. Is that exposed anywhere?*

Yes. The `anthropic_beta_claude_tag_slack_workspaces` data source returns a read-only `sources` object on every item, and its `model` and `reply_mode` blocks report the settings level that each value in `settings` comes from. Both `items.sources.model` and `items.sources.reply_mode` have the same six nested attributes: `default`, `slack_channel`, `slack_default`, `slack_grid_channel`, `slack_parent_channel` and `slack_workspace`.

```hcl
data "anthropic_beta_claude_tag_slack_workspaces" "all" {
  include_inherited = true
}
```

With `include_inherited = true`, `settings` holds what applies once the organization's Slack defaults are taken into account, and every member of `sources` names a level. The provider is in public beta, so breaking changes are possible.